Hundreds of submission forms and poster images arrive at a film festival each spring. The festival's developer wants an agent to open them in a working directory, sort the entries into categories and leave behind a draft schedule. Before writing any code, she has to choose where to run it.

The design pairs the Files API, which stores uploads under a `file_id`, with Managed Agents, which mounts them in a session's sandbox. Three platforms support that pairing, each with any model: the Claude API, Claude Platform on AWS, and Claude Models on Google Cloud (Anthropic managed). Managed Agents is not listed for the Files API on Microsoft Foundry (hosted on Anthropic), where only the Messages API is.

On any of the three, the forms are mounted read-only under `/mnt/session/uploads`. The agent writes the schedule to `/mnt/session/outputs/`, and the app downloads it with the Files API.